# Design note: a detail view for a Claude API federation issuer

**Purpose.** Our internal admin tool needs a screen that shows one federation issuer. In the Claude API, a `FederationIssuer` object records an external identity provider (IdP) that the organization trusts for the RFC 7523 jwt-bearer grant, so the screen tells an administrator which outside IdP has that trust. The data comes from the Get Federation Issuer endpoint, called with an OAuth access token that has the `org:admin` scope; an Admin API key is not accepted.

**Layout.** The grouping below is our own, and the field names are those in the endpoint's example 200 response, where `type` is `"federation_issuer"`.

| Panel | Fields |
|---|---|
| Identity | `id`, `name`, `issuer_url` |
| Settings | `jwks`, `check_jti`, `max_jwt_lifetime_seconds` |
| Polling | `poll_status`, `jwks_polling_disabled_at` |
| History | `created_at`, `created_by_actor_id`, `updated_at`, `updated_by_actor_id`, `archived_at`, `archived_by_actor_id` |

**Nested values.** Two of these fields are objects, so each needs sub-rows. For `jwks`, the example response contains `ca_cert_pem`, `discovery_base` and a `type` of `"discovery"`. That inner `type` is separate from the top-level `type`, and the screen should label it as belonging to `jwks`.

For `poll_status`, the example gives one number, `consecutive_failures`, and two timestamps, `last_fetched_at` and `next_poll_at`. The Polling panel shows these three as sub-rows, with `jwks_polling_disabled_at` beside them as a top-level field that is not part of `poll_status`.